**Q: My Claude skill's skill.md has gotten enormous, and half of it only matters in rare edge cases. Does everything really have to live in that one file?**

No. A custom Claude skill is a directory, and skill.md is only the minimum it must contain. Content that won't fit comfortably in skill.md, such as sections that apply only to specific scenarios, can move into additional files in the same skill directory. A typical choice is a REFERENCE.md file that holds supplemental and reference information.

After moving the material, mention the new file inside skill.md. That reference helps Claude decide, while executing the skill, whether it needs to access the extra resource. Before uploading, check that every file you reference exists in the correct location.